A minute's wait followed by another attempt is the fix when Messages API calls return a 503 soon after a workspace receives its bucket. Platforms that provide Enterprise Frontier Safeguards (EFS) to their own customers on Claude Platform can run into this at that point. Real traffic should be held back until the platform has verified the setup. The error in this situation is named `storage_not_ready`.